**Worker authentication on cloud platforms**

The worker in a Claude Managed Agents (beta) self-hosted sandbox is the program you run to carry out the agent's bash and file tool calls on your machines. It normally authenticates with an environment key. On Claude Platform on AWS and on Claude Models on Google Cloud (Anthropic managed), the worker uses that platform's credentials, and the environment key plays no part.